`microsoftAuthBroker` gained a `required` option for third-party (3P) deployments in Claude Desktop v1.49585.0 (2026-09-08). With `required`, Microsoft 365 sign-in fails when the OS sign-in broker is unavailable instead of falling back to the browser, so the refresh token always stays held by the broker. The option also removes the token cache that an earlier browser sign-in left on disk. Earlier versions treat `required` as `disabled`, meaning browser sign-in only, so it should be set only once every device is on v1.49585.0 or later.